More than 600 million visits a month went to apps made on a single app-building platform, Lovable, according to an Anthropic customer case study. The same study gave two measures of building activity: over 200,000 projects created per day, and a total above 50 million projects since the November 2024 launch. These figures describe Lovable, which builds with Claude, as of the time of Anthropic's case study.